**Token ledger: auditing a folder of CSV exports with the Claude bash tool**

An analyst wants Claude to survey a directory of CSV exports and back it up. The application uses the Python SDK with the bash tool, through which Claude requests shell commands that the application executes locally.

```python
client = anthropic.Anthropic()

response = client.messages.create(
    model="claude-opus-5-6",
    max_tokens=1024,
    tools=[{"type": "bash_20250124", "name": "bash"}],
    messages=[{"role": "user", "content": "Size up the CSV files here, then back up ./data."}],
)
```

**Fixed entries.** `claude-opus-5-6` falls in the group of Claude 4.7 and later models (the same rate covers Claude Mythos Preview), where the tool definition adds 325 input tokens to the request. With `claude-sonnet-4-6`, one of the Claude 4.6 and earlier models, it would add 244, which is 81 fewer. In both cases the per-model tool use system prompt, applied whenever any tool is present, is a separate entry on top.

**Variable entries.** Everything returned from the shell consumes further tokens: stdout and stderr, error messages, and large file contents. Three typical file operations show how the size varies:

- `wc -l *.csv && ls -lh *.csv` reports line counts and sizes, so its output grows with the number of files.
- `tar -czf backup.tar.gz ./data` writes the backup to disk in an archive file.
- `find . -name "*.py" | xargs grep "pattern"` locates a string in the processing scripts, and a common pattern can match a great many lines.

**The entry that can fail the request.** Suppose a command dumps an entire export. The Claude API will not trim that `tool_result`, and an oversized request is rejected. The application has to truncate first, for example by keeping 100 lines and adding a note that gives the total line count.